**Redesigning a coding assistant that interrupts too often**

A coding assistant on Claude Sonnet 5 needs user input at many points, and its builders want stronger results and better token efficiency together. Reducing the human interactions that the product requires is one recommended change, and it makes it important to put the task, intent and relevant constraints into the first human turn. Two further changes serve the same aims: adding autonomous features such as an auto mode, and running with the effort parameter at `high` or `xhigh`.